**I'm new to the Anthropic Terraform provider. When the Claude Tag channels data source points at a parent channel as the origin of a setting, I figured it would hand me an attribute like a "parent ID" holding Slack's own C-something code. Is that how it works?**

Not quite, on both counts. In `anthropic_beta_claude_tag_slack_channels`, the `slack_parent_channel` level contains one read-only string, and it is named `slack_channel_id`. Its value is the parent channel's identifier, which starts with `slch_`, rather than Slack's identifier starting with `C` or `G`. This shape appears under `items.sources.instructions`, `items.sources.model` and `items.sources.reply_mode`, the objects that report which settings level each of those values comes from. For instructions, the path is `items.sources.instructions.slack_parent_channel.slack_channel_id`.